`allowedWorkspaceFolders` changed for third-party deployments in Claude Desktop v2.31226.0 (2026-10-08). In SSH sessions, Claude's file tools could no longer modify a folder marked `ro`, which matched how a local Code session behaved. The restriction had exceptions: it was not enforced on Windows hosts, and it was not enforced on a host that had Claude Code managed settings of its own. The key's help text listed the other limits.